**How does the Resume Generator demo turn research into a Word file?**

*I figured the agent in the Claude Agent SDK resume demo just writes the `.docx` out directly as text. Am I missing a step?*

You are missing one: the demo writes code first. When its web research is done, the Resume Generator demo from the anthropics/claude-agent-sdk-demos repository generates a JavaScript file whose job is to create the resume with the `docx` library, a library for Word document generation. It then executes that script, and running the script is what produces the `.docx` file. So the order is search, gather details, generate the JavaScript, and execute it. The finished one-page resume lands at `agent/custom_scripts/resume.docx`.